An accessibility-audit tool on the Claude API reviews a website's checkout, search, account and blog areas one after another in a single conversation. The areas have nothing to do with each other, yet the audit lasts as long as all four reviews added together.

Subagents fit here. A subagent is a separate request, with its own context, that handles one independent subtask and returns only its finding. The application starts one per site area and runs them concurrently, then passes the four findings to the main agent. The audit now waits for the slowest review instead of the sum.

Cost can rise. Each subagent reads its own context, and requests sent at the same moment do not share a prompt cache, so four simultaneous requests carrying the same audit guidelines cannot count on caching to share them.